Workload Identity Federation (WIF) for the Claude API on AWS has three practical prerequisites. First comes an AWS workload with an IAM role attached: an EKS pod, ECS task, Lambda function, or EC2 instance. Second, the `aws` CLI or an AWS SDK must be available in that workload. Third, the person doing the setup needs permission in the Claude Console to create service accounts, federation issuers, and federation rules for the Anthropic organization.